**Finding where Cowork data was saved**

Claude Cowork data on Team and Enterprise plans ends up in one of two places, depending on where the session ran. Conversation history kept on the user's own computer comes from a local session. When a session and its files are saved to the member's Claude account, the work ran on Anthropic's infrastructure, which Cowork calls a session in the cloud.